Cheng, who configures laptops for an engineering consultancy on Amazon Bedrock, copied two large-context flags onto every model in his list, hoping to unlock more room. For `us.anthropic.claude-opus-5`, the assumed size stayed the same.

That is expected in Claude Desktop on third-party (3P). `us.anthropic.claude-opus-5` is recognized as a model with a native 1M context window. Such an ID doesn't need `supports1m` (which adds a **1M** picker entry) or `prefer1m` (which starts new conversations on the 1M window), and setting them doesn't change the assumed window. A plain string in `inferenceModels`, the picker's model list, is enough:

```json
{
  "inferenceModels": ["us.anthropic.claude-opus-5"]
}
```

Claude Desktop versions earlier than 2.19675.0 are documented separately for sessions on an LLM gateway. "Extended context" in the Claude Code documentation lists the models that run with the 1M window by default.